An `ant` CLI profile that holds only the organization-administration OAuth scope is unable to call Claude through the Claude API. Such a profile results from logging in with `--scope "org:admin"`, since that option swaps out the usual scopes entirely. When both administration and the normal scopes are wanted on one login, the additive choice is `ant auth login --admin`, which needs `ant` 1.39.0 or a later release.